**The Claude Code GitHub issue tracker as a fallback for `/feedback`**

The tracker at https://github.com/anthropics/claude-code/issues is where you can report a Claude Code bug when `/feedback` answers that it is disabled by your organization's policy. Open an issue there and describe the problem. Anyone can read the issues in that repository, so leave out code, transcripts and anything else confidential.